**Q: I'm building a desktop app in Electron and want Zoom meetings to run inside it. Is there anything in Anthropic's plugin repos that helps Claude with that?**

Yes. The `zoom-meeting-sdk-electron` skill belongs to the partner-built Zoom plugin in Anthropic's knowledge-work-plugins GitHub repository, at this path:

```
partner-built/zoom-plugin/skills/meeting-sdk/electron/SKILL.md
```

The Zoom plugin is a Claude plugin for planning, building and debugging Zoom integrations. This particular skill is meant for Electron desktop apps that embed Zoom meetings through the Electron wrapper of the Zoom Meeting SDK. Its description names five topics: the Node addon wrapper, JWT auth, the flows for joining and starting meetings, settings controllers, and raw data integration.